For each product category of a company being modeled, Claude records the individual sub-products, sums them into a category total, and adds two percentage rows: percent of total revenue and year-over-year growth. Services revenue and other revenue each receive their own row. Both rows sit above total revenue and total revenue growth %, which close the table. This structure is the Revenue by Product/Category template in Task 2, Step 2 of the initiating-coverage skill, part of the equity-research plugin in Anthropic's `anthropics/financial-services` GitHub repository.